**I'm new to Zoom development and my integration is broken. What should I have ready before Claude starts working through it with the debug-zoom-integration skill?**

Gather five things, because they are the evidence that the skill tells Claude to request from you:

- The exact error text
- Your platform and SDK/runtime
- A relevant request or payload sample
- What worked versus what failed
- Whether the issue is reproducible or intermittent

Note the word "exact" in the first item: copy the error message itself. For the last item, check whether the failure happens on every attempt or only some of the time. The debug-zoom-integration skill is part of the partner-built Zoom plugin in the GitHub repository anthropics/knowledge-work-plugins, and it applies when something you have already built is failing.